**Combining server-side `fallbacks` with a thread**

A developer who wants server-side `fallbacks` on a threaded Claude conversation has one documented platform for it: the first-party Claude API. Microsoft Foundry and Claude Platform on AWS accept threads in beta, but the pairing with `fallbacks` is not documented for them. On Vertex AI and Amazon Bedrock threads are unavailable altogether. The feature is called message threads, and its beta is `message-threads-2026-08-12`.